Onboarding a new team at a payroll software company takes a long checklist: create a workspace, add existing users, set up a service account, invite new hires, and pull a usage report. The platform engineer wants to know how much of it can live in code.

The Anthropic Terraform provider's organization resources cover part of the list by calling the Admin API. They manage workspaces and their members, service accounts and federation rules, encryption keys, and OpenTelemetry destinations. The first three tasks map to `anthropic_workspace`, `anthropic_workspace_member`, and `anthropic_service_account`.

Other parts of the Admin API fall outside these resources, including Developer API keys, invites, and usage reports. For those, the engineer calls the Admin API directly. The onboarding process ends up as a Terraform configuration plus direct calls for the invites and the report.